Raising a GitHub repository from read-only to write access in a Claude Tag Bundle, or lowering it from write access to read-only, calls for one request that carries both lists. The repository appears in its new list and is absent from its old one. The two fields are `repositories` for write access and `read_only_repositories` for read-only access, and they are sent together in the body of the Claude API's beta Update Bundle Repositories call, `POST /v1/organizations/claude_tag/bundles/{bundle_id}/repositories`.